**Q: I assumed backdooring a language model takes a huge amount of poisoned data, and that safety training would wash it out anyway. True?**

Both assumptions conflict with what Anthropic's "Zero Trust for AI Agents" guide reports. It says Anthropic research demonstrated that injecting just 250 malicious documents can successfully backdoor LLMs ranging from 600 million to 13 billion parameters. The guide also states that these backdoors persist through safety training, including supervised fine-tuning and RLHF (reinforcement learning from human feedback).

The guide files this under model supply chain risks, which include poisoned weights and compromised fine-tuning data that introduce backdoors persisting through deployment.